**A 400 error after rewriting an old reminder**

Suppose an agent on the Claude API regenerates earlier reminders with a fresh timestamp on each request, or deletes reminders the model no longer receives. With a model that has preserved thinking, all thinking blocks after the altered message then fail the prefix check, and a 400 error is possible. The rule being broken concerns turn-scoped system messages, the beta `role: "system"` messages marked `clear_at: "next_user_message"`. After a later user message clears one, it still belongs to the history, so store it as first sent and replay it verbatim, with its `clear_at` value untouched.